A team that first connected GitHub Actions to the Claude API by clicking through the Claude Console wizard does not need different settings to do the job programmatically. For Workload Identity Federation, the federation issuer values (such as the issuer URL `https://token.actions.githubusercontent.com` with discovery mode) and the federation rule values (such as the subject prefix and the audience `https://api.anthropic.com`) stay identical. You either type them into the wizard or send them to Anthropic's Admin API.